The network diagram for a vending-machine restocking planner has a footnote: calls to the company's AWS keys are accepted only from a short list of addresses. Its developer is about to let Claude use one of those keys and wonders whether the footnote matters.

It belongs on the checklist before setup starts. With customer-managed encryption keys (CMEK), Anthropic is given access to the organization's AWS KMS key through a published IAM role. A prerequisite on the AWS side is that any IP restriction on AWS KMS access allows Anthropic's outbound IP addresses. A key policy naming Anthropic's role doesn't replace this step; the address restriction is its own prerequisite. The developer asks whoever maintains the list to add Anthropic's outbound IP addresses, then goes on to write the key policy and create the key.